Adspirer Search Ads, a paid search agent for Google Ads and Microsoft Advertising (Bing Ads) listed on the Claude marketplace, has 15 tools in total. Five of them are setup and status tools: `start_here`, `activate_ad_accounts`, `get_connections_status`, `get_tool_schema` and `get_usage_status`. The other ten include platform tools such as `google_ads_read` and `bing_ads_write`.